**Our storage layer saves only the visible text of each reply and rebuilds the history from that. Is this a problem going from Claude Opus 5.5 to Claude Opus 5.6?**

Yes. With Claude Opus 5.6 on the Messages API, keep earlier turns unchanged and send every thinking block back, so your store has to preserve those blocks too. The step applies when coming from Claude Opus 5.5, 5, 4.8, 4.7, 4.6, 4.5, 4.1, Claude Sonnet 5.5, or Claude Sonnet 5.

If you use several accounts, also record which one each conversation started in. A conversation must stay in its original account or a linked one. That account step is listed for all seven of those Opus models and for Claude Sonnet 5.